**Set arithmetic in Python: 17 models minus 7**

Interleaved thinking, in which Claude reasons between tool calls, is Available through the Messages API for different models on different platforms. Python sets of display names make the relationship among three platforms easy to verify.

```python
foundry_anthropic = {
    "Fable 5.2", "Fable 5.1", "Fable 5",
    "Mythos 5.2", "Mythos 5.1", "Mythos 5",
    "Opus 5.6", "Opus 5.5", "Opus 5", "Opus 4.8", "Opus 4.7", "Opus 4.6",
    "Sonnet 5.6", "Sonnet 5.5", "Sonnet 5", "Sonnet 4.6",
    "Haiku 5.5",
}
google_managed = set(foundry_anthropic)

foundry_azure = {
    "Opus 5.5", "Opus 5", "Opus 4.8",
    "Sonnet 5.6", "Sonnet 5.5", "Sonnet 5",
    "Haiku 5.5",
}

assert len(foundry_anthropic) == 17
assert len(foundry_azure) == 7
assert foundry_anthropic & google_managed & foundry_azure == foundry_azure
assert len(foundry_anthropic - foundry_azure) == 10
```

The second set copies the first because Microsoft Foundry (hosted on Anthropic) and Claude Models on Google Cloud (Google managed) support exactly the same models: six from the Claude Fable and Claude Mythos families, six Claude Opus, four Claude Sonnet, and Claude Haiku 5.5.

The third assertion shows that everything Available on Microsoft Foundry (hosted on Azure) is also Available on the other two. Those seven models are therefore the ones common to all three platforms.

The subtraction leaves ten models that Azure-hosted Foundry does not list: Claude Fable 5.2, 5.1 and 5, Claude Mythos 5.2, 5.1 and 5, Claude Opus 5.6, 4.7 and 4.6, and Claude Sonnet 4.6.

Beta models are outside these sets. Anthropic-hosted Foundry adds two in beta to its 17, Claude Opus 4.5 and Claude Haiku 4.5, and Azure-hosted Foundry adds one to its 7, Claude Haiku 4.5. Both models interleave only with the deprecated extended thinking and the beta.